**Why a teammate never received a message**

A full disk, missing write access to the directory, or an inbox lock that another agent holds too long can each stop a message between members of a Claude Code agent team. Delivery depends on Claude Code creating or updating the recipient's mailbox file, so a failed write means nothing reaches the teammate. Those mailbox files live under `~/.claude/teams/{team-name}/inboxes/`.